**When is a plain path enough in the Anthropic CLI?**

*I've learned to write `"@./scan.pdf"` inside message bodies with `ant`. Now I'm uploading a file to the Claude API and can't tell whether the same prefix is required there.*

It isn't. Flags that natively take a file path accept a bare path, and `--file` on `ant files upload` is one of them:

```sh
ant files upload --file ./scan.pdf
```

The `@` prefix serves another purpose. Inside a stdin body or a structured flag value such as `--message`, it tells `ant` to replace a string with the contents of the named file. A flag like `--file` already expects a path, so it needs no such marker.